A developer building a recipe-planning app in Python bills her Claude usage through Google Cloud Marketplace. She has glued together a URL string in her code and wonders which pieces belong in it.

The service she uses is Claude Models on Google Cloud (Anthropic managed), the Anthropic-operated Claude API reached through a Google Cloud project. It is configured with three values: a Google Cloud project ID, an Anthropic workspace ID and a location. The SDK client, which is in beta, builds the endpoint URL from them, so SDK code should never contain a hand-written endpoint. She deletes the string and sets the values in the environment:

```bash
export ANTHROPIC_GOOGLE_CLOUD_PROJECT=recipe-planner
export ANTHROPIC_GOOGLE_CLOUD_WORKSPACE_ID=wrkspc_...
```

```python
from anthropic import AnthropicGoogleCloud

client = AnthropicGoogleCloud()
```

The third value, location, defaults to `global` and can stay unset.